**Q: Three replicas of our service share one identity token file. Can they all trade that same JWT for Claude API access tokens?**

That depends on whether the JWT has a `jti` claim. In Workload Identity Federation, an assertion (the JWT that you submit for exchange) carrying `jti` is single use for each issuer. The first replica's exchange goes through, and Anthropic rejects later exchanges with the same `jti` as replays.

The check is controlled by the issuer's `check_jti` field, which is enabled by default. Assertions with no `jti` claim aren't subject to it at all. If your tokens do include `jti` and the check stays on, each exchange needs a JWT with a `jti` that hasn't been used yet.